**Recognizing that an Okta exchange worked**

After configuring Okta federation for the Claude API, a developer can confirm success by looking at the exchange response. A token with the prefix `sk-ant-oat01-` means that Anthropic accepted the Okta JWT (JSON Web Token) through Workload Identity Federation and issued its own credential. That credential arrives in the `access_token` field, and its lifetime, counted in seconds, arrives in `expires_in`.